An IT administrator at a small design studio wants to give one new hire a separate area inside the studio's Anthropic organization, and he wants the change written down as code. The smallest match in the Anthropic Terraform provider's repository (anthropics/terraform-provider-anthropic) is the organization `quickstart` example, found at `examples/organization/quickstart/`. It creates a workspace with one member.

This example accepts either of two credentials: an `org:admin` profile or an Admin API key. That makes it more flexible than the three other organization examples, `federated-ci`, `federated-ci-gitlab` and `federated-ci-hcp-terraform`, which list only the `org:admin` profile. With a credential set up, he runs:

```bash
cd examples/organization/quickstart
export TF_VAR_organization_id="<organization ID>" # `ant auth status` shows it
terraform init
terraform apply
```

The repository has a second example called `quickstart`, under `examples/managed-agents/`, which creates an environment and an agent instead.